**Troubleshooting: handling a tool call and sending the follow-up request (Claude API, Python)**

*An IndexError appears when reading the tool call.* The usual cause is code such as `response.content[1]`, which assumes that a text block always comes first and that the tool use block (Claude's request to run your function) comes second. Claude sometimes writes no text before the tool use block, and the fixed index can then point past the end of the list. Select the block by type:

```python
tool_use = next(b for b in response.content if b.type == "tool_use")
```

*The follow-up request contains only the tool result.* A request that returns tool output has to carry the complete conversation history. Check that `messages` holds three entries in order: the original user message, the assistant message with the tool use block, and the user message with the tool result block.

*The `tools` parameter was dropped from the follow-up request.* Leaving it out can seem reasonable when the tool has already run and no further call is expected, but the tool schema (the definition of the tool that you give to Claude) is still required. Claude relies on it to understand the tool references that now appear in the conversation history.

A follow-up request that satisfies the last two checks looks like this, for a date and time tool whose schema is stored in `get_current_datetime_schema`:

```python
client.messages.create(
    model=model,
    max_tokens=1000,
    messages=messages,
    tools=[get_current_datetime_schema]
)
```

Here `messages` is the full history ending in the tool result, and `tools` repeats the schema.